**Asking for events or holding a request open**

A Model Context Protocol (MCP) client that wants to send a request and get a response calls `events/poll`, the poll mode. One that prefers to keep a single request open and receive events as notifications calls `events/stream`, the push mode. Webhook is the third option. No mode is required, so a client should check which ones a given event type advertises. All three are delivery modes of the Events extension from SEP-3415 (created 2026-10-05), which covers protocol revision `2026-07-28` onward.